# Worked example: three observations after a Claude Security scan

A developer runs the Claude Security plugin for Claude Code on her own repository and afterwards has three notes. She checks each against the plugin's security policy.

**Note 1: the hooks in her repository's `.claude/` directory ran during the scan.**
This is the documented behavior. A scan, like a fix, takes place in her Claude Code session under her permissions. The plugin supplies no isolation layer, so the repository's `.claude/` settings and hooks, its `.git/config` and everything else that the session loads from that directory apply as usual.

**Note 2: she later finds a bug in her own application that the report never mentioned.**
The policy classes this as a quality issue. Scans are best-effort by design, and findings about the user's code are out of scope for security reports, so the miss is not a vulnerability in the plugin.

**Note 3: while reading one of the plugin's own scripts, she spots what looks like an exploitable flaw.**
Here the policy asks her to act. It says that a security tool is held to the standard it applies to other people's code: "If you find a vulnerability in the plugin itself, report it."

For the third note she drafts a private report. She copies the plugin version out of `.claude-plugin/plugin.json`, writes down her platform and her Claude Code version, lists the steps that reproduce the flaw, and describes the impact she believes it has. The policy asks reporters to include what they can of those four items, so she supplies all that she has.